**`nextFireAt` in `CronList` output (Claude Agent SDK, TypeScript)**

`nextFireAt` is an optional number on each entry of the `jobs` array that the `CronList` tool returns. It gives that job's next run time in epoch milliseconds and includes jitter, the timing offset applied to a scheduled run. No value is earlier than the `CronList` call itself. If a job's time passed without a run, the field holds the time of the call. TypeScript Agent SDK v0.3.299 or later and Claude Code v2.1.299 or later are required.

```typescript
// Excerpt of CronListOutput
type CronListOutput = {
  jobs: { id: string; nextFireAt?: number }[];
};
```